The example desk pet in Anthropic's claude-desktop-buddy repository is an ESP32 device that connects over BLE (Bluetooth Low Energy) to the Claude desktop apps for macOS and Windows. It has seven states: `sleep`, `idle`, `busy`, `attention`, `celebrate`, `dizzy` and `heart`. Each state has its own trigger and its own animation. A pending approval, for instance, triggers `attention`, in which the pet looks alert and the LED blinks, while shaking the device triggers `dizzy`, with spiral eyes and wobbling.